A board-game marketplace rewrites seller listings in bulk. A moderator halted one batch by hand in the morning, and another stopped at the spending cap by noon. After a higher cap was set, only the second one moved.

The batches are dynamic workflow runs in Claude Managed Agents (beta), where the agent spreads many-piece work across threads. Raising or removing the session's budget resumes the runs that the budget paused. Each gets a `workflow_run.status_running`, even one that had no thread at work, and the session reports `running` again unless a call is waiting on your client.

A run paused by your `user.interrupt` can't be counted on to resume that way. Send a `user.message` asking the agent to resume it, after the budget change, because messages return 400 while the session is `idle` with `budget_reached`. The budget's amount is in cents: "500" is $5.